# Design note: tasks in Claude Desktop after v20.3155.1

**Scope.** This note covers how tasks changed for third-party (3P) deployments in the release of 2026-12-24, and what an administrator should adjust.

**Reach.** Tasks became available on most computers that can't run Claude's virtual machine. They have no shell there. Scheduled tasks started to run on those computers, and new conversations on them became tasks. Deletion follows the type of conversation, so `taskSessionRetentionDays` (formerly `coworkSessionRetentionDays`) governs them and `chatSessionRetentionDays` doesn't.

**Fallback to the browser.** A task sometimes has a step that no connector can do. Where `builtinBrowserEnabled` is `true`, Opus, Sonnet, and Haiku 5.5 and later began to carry out that step on the app's own site in the built-in browser. The control is per site: an entry in `builtinBrowserBlockedDomains` keeps Claude off it.

**Approvals.** The new setting `skipApprovalsEnabled` defaults to off. Turning it on gives people the choice "Skip all approvals" for tasks, under which Claude doesn't ask before using tools, editing files, or fetching web pages. The risk is to organizational data. Administrator decisions on single tools survive the choice: blocked tools and tools set to `ask` keep those states.

**Measurement.** The OpenTelemetry data of tasks moved from one `user.id` for each task to one shared by all tasks on a computer. Reports that count users from this field can show a lower number after the update, so figures from before and after it aren't directly comparable.